About 5-10 ms per frame at 720p is the estimate that the partner-built Zoom plugin, in Anthropic's knowledge-work-plugins repository, gives for converting YUV video in a Windows app. Its Windows Video SDK guide warns that some frames should be expected to drop at high resolutions. For threading, it says to take the conversion off the UI thread, and for memory allocation, to consider pre-allocated buffers. These considerations apply to the Zoom Video SDK's self-rendered path, the Raw Data Pipe.